The sole engineer behind a community-garden scheduling bot writes a throwaway Python script whenever she needs to deal with the notes that her Claude Managed Agents bot keeps between conversations. She would like to do such chores from the terminal she already has open.

Those notes live in a memory store, a workspace-scoped collection of small text documents that persists across sessions and is mounted into a session's container as a directory. Memory stores are in public beta, and the `ant` CLI has commands for managing them. The commands take this form, with the specific action replacing the dots:

```
ant beta:memory-stores ...
```

The command line is one of several routes to the same feature. Application code can use SDK calls such as Python's `client.beta.memory_stores.*`, or raw HTTP under `/v1/memory_stores`, while `ant beta:memory-stores` serves work done from a shell.